A colleague forwards a tip to the developer of a crossword-clue generator. It comes from Anthropic's "Prompting best practices" guide and mentions Claude Opus 5 by name, while the generator runs on Claude Haiku 5.5. The developer is about to paste it into the production prompt.

The rule for reading the guide's general techniques has two halves. A technique that names no model applies to current Claude models, so advice such as being clear and direct carries over to Claude Haiku 5.5. A technique that names a model should be treated as measured on that model, and tested against your own evaluations before it is applied to another.

This tip falls in the second half. The developer runs the generator's evaluation set of answers and clues on Claude Haiku 5.5, with and without the change, and adopts the tip only if the results support it.